Whether a new feature or processing activity needs a privacy impact assessment (PIA), needs a data protection impact assessment (DPIA), or can go ahead is answered with one of four results: PROCEED, PIA REQUIRED, DPIA MANDATORY or STOP. Alongside the result come a table of conditions, a question about lawful basis, and an offer to begin the PIA without leaving the conversation; the check also covers policy conflicts and handoffs. In the Claude for Legal `privacy-legal` plugin, the command for this is `/privacy-legal:use-case-triage [activity]`.